**Q: Clicked Code in the Claude desktop app, got a message instead of a session. Fix?**

The fix depends on which message appeared after you clicked the **Code** tab, where Claude Code lives in the desktop app:

- **A prompt to upgrade** means you need to subscribe to a paid plan first. The standard setup calls for Pro, Max, Ultra, Team, or Enterprise.
- **A prompt to sign in online** means you should complete that sign-in and then restart the app. The restart is part of the fix.
- **A 403 error** calls for the authentication troubleshooting steps.

Installing Node.js or the CLI isn't needed in order to use the tab, since the app already includes Claude Code.